Yusuf, an Owner of a nonprofit's Claude Team organization, wants to move his old chats over but can't find "Close your personal account," the entry in Settings > Account where a migration starts. He works through these checks, which apply on Team and Enterprise plans:

- Confirm that he has switched to the organization account.
- Confirm that he has a seat in the organization. Owners need one too.
- Confirm that the personal account uses the same email address.
- If the subscription came from the Apple App Store, look for "Move to [your organization]" instead.
- If a banner at the top of Claude says "Choose what happens to your personal data," use that banner.

In Yusuf's case, the seat was missing. For someone who passes every check and still sees nothing, the organization's settings may be the reason, and an admin is the person to ask.